**Three mistaken assumptions about Claude's code execution tool**

The code execution tool in the Claude API runs code in a sandboxed container on Anthropic's servers. Developers new to it sometimes arrive with the following beliefs.

**"Whatever Claude created is lost once the response returns."**
Containers can be reused. Take `container.id` from a response and pass it to later requests, and the container's state carries over. That state covers files, such as a cleaned CSV from an earlier step. It also covers Python variables with programmatic tool calling, the mode in which Claude composes tool calls into a script that runs in the container.

**"The reply is one piece of text."**
The response alternates between text and tool result blocks. Claude's explanation arrives in `text` blocks, and `server_tool_use` blocks record what Claude is doing, with the result blocks interleaved among them. Code that reads only the first block sees a fraction of the reply.

**"A filename from the sandbox is safe to use as a path."**
A name that contains directory parts, such as `../../settings.txt`, could direct a write outside the intended folder. This is a path traversal attack. Always strip a downloaded file's name down to its final component before writing, and keep the files in a dedicated output directory. In Python:

```python
import os

def save_download(filename, data):
    os.makedirs("claude_output", exist_ok=True)
    safe_name = os.path.basename(filename)
    with open(os.path.join("claude_output", safe_name), "wb") as f:
        f.write(data)
```

The equivalent call in TypeScript is `path.basename()`.